`bearer` credentials in a Claude Tag Bundle carry their secret in `headers`, inside the `auth` object. The Claude Tag API (beta, Claude Enterprise organizations only) applies three limits there:

| Item | Limit |
| --- | --- |
| `headers` | 1–16 entries |
| A header's `name` | 128 bytes |
| A header's `value` | 8,192 bytes |

Sending no entries is outside the range, just as sending 17 is. Any request beyond these limits returns `400`, and the response has no error code.